**Q: I've been in sales a long time and I hate generic openers. How does the Common Room compose-outreach skill decide what to lead a message with?**

A: The skill has Claude pick the 1–3 strongest hooks, the signals that a message is built around, and rank them on three criteria. Recency favors the last 7–14 days. Specificity means a concrete action that the target took, and the skill's examples are a community question or a new hire wave. It rules out "I noticed you're a customer" and industry trends as hooks that aren't specific. The third criterion is relevance to what your own product delivers. The email, call script and LinkedIn message are then written from the hooks chosen this way.